**Archive or delete: which one keeps a project's cost labels readable?**

*We're tidying up finished claude.ai projects, and finance still wants to look up the `cost_code` on each one through the API.*

Archive them. An archived project's project tags stay open to the Admin API, which reads and sets them as it does for any other project. Deleting is different: requests for a deleted project return a `404` error. With the Python SDK, the lookup for an archived project is the ordinary call:

```python
client = anthropic.Anthropic()

project_tags = client.beta.organization.apps.projects.tags.retrieve(
    "claude_proj_01KGp4eZNug9ri4kE35RSppq"
)

for key, value in project_tags.tags.items():
    print(f"{key}: {value}")
```

For a project with no tags, `tags` is `{}`. The Admin API for project tags is in beta for eligible Claude Enterprise organizations.